Entries to an interactive fiction contest are written in an obscure story-scripting language, and the organizer checks each one with Claude Fable 5.1 before judging. Her script sends the entry with the question "Does this program compile without errors?", and some harmless stories come back blocked.

A blocked request carries `stop_reason: "refusal"`, set when the model's safety classifiers stop it. Her request combines two things that make a mistaken block more likely on Claude Fable 5.1: compile-check phrasing and a lesser-known programming language. Each has its own fix.

First, change the question:

```text
Are there any bugs in this program?
```

Second, tell the model what the language is and how it works. Giving it access to the language's documentation is one way to supply that context. The two changes lower the likelihood of a false refusal; neither guarantees that one never happens.